**Q: Only getting 20 permissions back per call for an RBAC role. Can I raise that?**

You can. Twenty is simply the default page size of the Claude API's List RBAC Role Permissions endpoint (beta, Claude Enterprise organizations only). The optional `limit` query parameter controls how many items come back on each page, and it accepts any value from 1 up to 1000. To request the largest page allowed:

```bash
curl "https://api.anthropic.com/v1/organizations/rbac_roles/$RBAC_ROLE_ID/permissions?limit=1000" \
    -H 'anthropic-version: 2026-10-21' \
    -H "Authorization: Bearer $ANTHROPIC_API_KEY"
```

If you leave `limit` out, the endpoint goes back to 20 items per page.